Pre-built Agent Skills are ready-made packages from Anthropic that equip Claude for common document tasks, and four are available for immediate use:

* PowerPoint (`pptx`) creates presentations, edits slides and analyzes presentation content.
* Excel (`xlsx`) creates spreadsheets, analyzes data and generates reports with charts.
* Word (`docx`) creates documents, edits content and formats text.
* PDF (`pdf`) generates formatted PDF documents and reports.

They are offered on claude.ai, the Claude API and some cloud platforms, but not in Claude Code.